The `mid-conversation-tool-changes-2026-07-01` beta header enables Claude's mid-conversation tool changes, which offer or withdraw tools between turns, on six platforms: the Claude API, Amazon Bedrock, Claude Platform on AWS, Claude Models on Google Cloud (Anthropic managed), Claude Models on Google Cloud (Google managed) and Microsoft Foundry. The other header, `inline-tools-2026-09-15`, covers four of these and is not supported on Amazon Bedrock or Google managed Google Cloud. Wider reach does not make `mid-conversation-tool-changes-2026-07-01` the default, because `inline-tools-2026-09-15` is the one to send on any platform that accepts both.